The memory-management skill in Anthropic's productivity plugin, from the GitHub repository anthropics/knowledge-work-plugins, is marked as not user-invocable. The setting sits in the frontmatter, the metadata block at the top of the skill's `SKILL.md` file, which also gives the skill's name and its description as a two-tier memory system for decoding workplace shorthand. The relevant line reads:

```
user-invocable: false
```